An operations engineer at a media company wants a job to collect staff course records overnight, when nobody is at a desk. He has two worries: that the credential will lapse, and that it will depend on one colleague's account.

For Claude Academy enrollments, Anthropic's Admin API addresses both. The Admin API key with the `read:academy` permission doesn't expire and isn't tied to a person. As a result, an organization's systems can read the enrollment records without anyone signed in. His overnight job can use that key to call the read-only endpoint `GET /v1/organizations/academy/enrollments`. The organization's primary owner creates the key, and the feature is generally available on Enterprise plans for eligible Claude Enterprise organizations.